**A handover conversation: who can use our AWS KMS key on Claude Platform?**

Priya is taking over an Anthropic organization from Tomas. The organization uses a customer-managed encryption key (CMEK) held in AWS KMS.

**Priya:** We have one key and several workspaces. Which of them may use it?

**Tomas:** With only the key policy from Anthropic's CMEK setup, all of them. That policy covers the whole organization. We later added the condition that lists workspaces by compartment ID, which is the ID the key policy uses for a workspace.

**Priya:** And if the list misses one?

**Tomas:** That workspace can't use the key. So the list has to contain every workspace that uses it, not just the ones you happen to be thinking about.

**Priya:** The support team wants the key on their existing workspace. Can I attach it today and update the policy tomorrow?

**Tomas:** Reverse that. The compartment ID goes into the key policy first, and attaching the key to the workspace comes second.

**Priya:** Next month there's a brand-new workspace for the mobile team. I was going to give it the key when I create it.

**Tomas:** Not with a workspace-limited key. Create the workspace without the key. The same ordering rule applies: its compartment ID must be in the policy before the key is attached. So you create it, add its compartment ID to the policy, and then attach.

**Priya:** Create, list, attach for new workspaces. List, attach for existing ones.

**Tomas:** Yes.